# Questions and answers: currency research with FXMacroData

**Which parts of the FXMacroData plugin for Claude deal with currencies?**
Among its components are two slash commands, `/pair-brief` and `/currency-context`, and a skill named `fxmacrodata`. FX in these descriptions means foreign exchange.

**What does `/pair-brief` produce?**
It produces a macro view of an FX pair, that is, one currency quoted against another. Four items are listed for it: the rate differential, the inflation gap, spot and upcoming event risk.

**How is `/currency-context` different?**
Its starting point is currency history. The command researches that history alongside four kinds of background: policy, curves, positioning and commodity context.

**Which command's description mentions upcoming events, and which mentions commodities?**
Upcoming event risk appears in the description of `/pair-brief`. Commodity context appears in the description of `/currency-context`.

**What does the `fxmacrodata` skill tell Claude to do?**
It directs Claude to use FXMacroData tools for a range of subjects. On the currency side, these include currency pairs, FX spot rates and FX sessions. Economic indicators include CPI (consumer price index) or inflation, GDP (gross domestic product) and jobs data. Central-bank policy rates, bond yields, commodities, COT (Commitments of Traders) positioning and economic release calendars are named as well.